**Expires in: one field, two token types**

**Expires in** sets how long a Claude Enterprise MCP tunnel token lasts, and it appears when an Owner creates either kind in claude.ai. For a setup token, which can add or revoke a CA on the tunnel, the lifetime is 1 day, with 7 days as the alternative. For a connect token, which tunnel clients connect with, the Owner selects a lifetime and should write down the resulting expiry date so it can be tracked.